**Q: I figured I could drop several `SYSTEM_PROMPT_DYNAMIC_BOUNDARY` markers into my `systemPrompt` array and get three or four separately cached sections. Does the TypeScript Claude Agent SDK work that way?**

It doesn't. The marker divides a custom prompt into two blocks, a static one and a per-request one. When it appears more than once, the first occurrence is the split and the SDK removes the others:

```typescript
systemPrompt: [a, SYSTEM_PROMPT_DYNAMIC_BOUNDARY, b, SYSTEM_PROMPT_DYNAMIC_BOUNDARY, c]
```

Here `a` is the first block, and `b` and `c` together form the second. An array with no marker at all is joined into one block, the same as passing one string. Splitting needs Claude Code v2.1.334 or later outside the Claude API and Claude Platform on AWS, or when pre-release capabilities are off.